**What are "legal artifacts" in Claude for legal teams? Are they fixed tools, or can we change them?**

You can change them. In Anthropic's "Claude for legal teams" offering, legal artifacts are ready-made templates that you edit to make your own. They are built for legal work such as scanning regulatory change, reviewing contracts and tracking renewals, and Anthropic describes them as new, ready-to-use tools that teams use across daily tasks. A team can ask Claude to tailor an artifact, and it can add its own data and plugins, where a plugin is a bundle of tools, skills and integrations that tunes Claude to an industry.